`lookup_code` and `validate_code` are two tools of the ICD-10 Codes connector, the lookup service bundled with the Claude for Healthcare plugin. In the icd10-cm-skill, which builds ICD-10-CM diagnosis codes from clinical notes, they serve as the confirmation step after a search. Once Claude has chosen a code, it is instructed to confirm it with one tool or the other. The skill states the requirement behind this as "every code on the claim must be valid and billable."